**Claude calls arrive with no link to the order that caused them**

A bakery's pre-order service records each checkout in OpenTelemetry and asks Claude to write pickup messages through the Anthropic Python SDK. The developer logs outgoing requests and finds nothing that ties them to the checkout trace.

That link travels in trace context headers such as `traceparent`. The Anthropic SDK writes these headers with the propagator, the OpenTelemetry component that puts context into headers, and it uses the one your application registered. Registering the W3C trace context propagator with OpenTelemetry makes `traceparent` appear on each request.

Suppose the bakery later adds HTTP client instrumentation that sends the same headers. The SDK's own copy can then be switched off, and the SDK keeps emitting spans:

```python
client = Anthropic(open_telemetry={"propagation": False})
```

The `propagation` option exists in every SDK except C#. Passing `open_telemetry` overrides the `ANTHROPIC_OPEN_TELEMETRY*` environment variables as a whole.